**Questions and answers on what Lacuna Research covers**

*How large is the collection?*
The Claude marketplace listing for the Lacuna Research connector puts it at over 2.3 million papers and preprints. Alongside them it counts 215,000 authors, 6,200 venues and 28,000 research directions.

*Which fields does it span?*
The listing gives the fields as deep learning, computer science and AI.

*Where do the papers come from?*
They are drawn from arXiv, OpenReview and major machine learning venues. NeurIPS, ICML, ICLR, CVPR and ACL are among those venues. Preprints are included as well as papers.

*Is Claude limited to a short summary of each paper?*
No. Through the connector Claude can read a paper's full text in addition to its summary, and it can read the figures and the related papers too.

*How many tools does the connector have, and what are they called?*
It has 13. Four have "author" at the start of their subject: `get_author_context`, `get_author_directions`, `get_author_neighbors` and `get_author_papers`. Two are named for institutions, `get_institution_authors` and `get_institution_context`, and two for research directions, `get_direction` and `get_direction_papers`. The remaining five are `search_lacuna`, `get_paper`, `get_resource`, `get_hypothesis` and `get_venue_context`.